`model.inference_geo` is a read-only String in `anthropic_beta_bedrock_agent`, the data source of the public beta Anthropic Terraform provider that retrieves a Managed Agents agent on Amazon Bedrock. It gives the geographic region for model inference. When it is unset, requests fall through to the workspace's default_inference_geo.

```hcl
data "anthropic_beta_bedrock_agent" "example" {
  agent_id = "<agent ID>"
}

output "geo" {
  value = data.anthropic_beta_bedrock_agent.example.model.inference_geo
}
```